Hundreds of farms upload tractor service logs to an equipment-maintenance tool, and Claude marks each entry with one of a fixed set of repair codes. Before offering Enterprise Frontier Safeguards (EFS) on Claude Platform, the developer starts a spreadsheet to check every farm's eligibility.

Most of that work may be unnecessary. If the tool enforces its limits, it is a non-promptable offering, one that reliably restricts the instructions, the output, or both, so the product determines what Claude can be used for. With EFS on Claude Platform, such an offering can serve all of its end customers (the developer's own customers). Eligibility is required only of those who store their own safety data and review their own Safety Cases. This rule is specific to EFS on Claude Platform; EFS on a cloud platform, including Claude Platform on AWS, and zero data retention are handled differently.